With a fresh signer ready, a developer at a marina-booking service is tempted to push the new certificate to the servers right away and tell the claude.ai admin afterward. The berth-availability tool runs on two installs of a Claude Enterprise MCP tunnel, using a server certificate that the service supplied.

The procedure for replacing that certificate's certificate authority (CA) puts the admin first. Work with an Owner (Owner or Primary Owner) to add the new CA to the tunnel, which needs room under the limit of two CAs. Only then renew the server certificate from the new CA, and do it on every install, not just one. Check the renewed certificate against the new `ca.crt` rather than the old file. Stopping the old certificate, the tool-call test and revoking the old CA follow afterward.